**Skill root in MCP-served skills**

The skill root, in SEP-2640 (MCP Skills Extension, created 2026-04-23, status Final), is the directory containing an Agent Skill's `SKILL.md`, not the root of the URI scheme. Internal references inside a skill are relative paths, as in the filesystem form of the Agent Skills specification, and a client resolves them against this root. A link to `references/GUIDE.md` in `skill://acme/billing/refunds/SKILL.md` becomes `skill://acme/billing/refunds/references/GUIDE.md`.